The question of why a number moved comes up weekly, whether or not anyone has had time to investigate. Claude Cowork can have the narrative written before standup by running a customized `/metrics-review` skill every Monday at 7am on the prior week's data, saving the narrative and charts to `Product/metrics/<week>`, and flagging anything that moved more than 10% week over week. The feature behind this is a scheduled task, created by asking Claude or by opening Scheduled in the sidebar.